**Prompt audit versus model upgrade in a Claude migration**

A prompt audit, meaning a review that cleans up dated prompt content, can matter more than moving to a newer Claude model. One measured migration had two arms. In the harder arm, which used a heavily dated, extended prompt, the model upgrade by itself barely moved accuracy, and auditing that same prompt recovered more than ten times the gap. In the milder arm, where only light cruft had been planted, the measured gap was about 2×. The multiple grows with how dated the prompt is.